# Worked example: asking Claude about a chart in a 340-page PDF

Priya has a 340-page annual report and wants Claude to explain a revenue chart. The footer under the chart reads "112", while her PDF viewer shows that she is on page 120.

**Step 1: Can it be uploaded?** Yes. The ceiling for PDFs in Claude is 1000 pages. Had the report run to 1,200 pages, Claude would have shown an "Uploaded file is too large" error, and she would have needed to divide it into smaller sections.

**Step 2: Attaching it.** Priya clicks "+" in the lower left corner of the chat box, selects "Add files or photos", chooses the report and clicks "Open". Dragging the file into the chat window would have worked too, and images can also be pasted from the clipboard.

**Step 3: What will Claude read?** At 340 pages, the file falls in the 101 to 1000 page range, where Claude processes only text. It can work with the report's prose but doesn't analyze the chart. Analysis of both text and visual elements (images, charts and graphics) applies to PDFs of 100 pages or fewer.

**Step 4: Getting the chart analyzed.** She saves viewer pages 101 to 140 as a new 40-page PDF and uploads that file, which is short enough for visual analysis.

**Step 5: Pointing to the page.** Claude should be given the page number shown in the PDF viewer, not the number printed on the document. In the full report that is page 120 rather than 112. In her excerpt, the viewer shows the chart on page 20, so she asks: "Explain the revenue chart on page 20."